**I'm new to Claude plugins. I assumed the Uber Eats one only covers big national chains. Is that right?**

No. The Claude marketplace listing for the Uber Eats plugin says its food delivery comes from thousands of restaurants, and it names both local and national ones. By the listing's account, you use the plugin to search and browse restaurants and dishes near you until you find the meal you want, and the food is delivered to your doorstep. The plugin's tagline, "Explore restaurants and dishes", likewise covers individual dishes as well as the restaurants themselves.